The `--channels` flag is the thing to check when a Telegram or Discord bot gives no pairing code for a Claude Code channel. Channels are research preview plugins that push messages into a running session, and the setup restarts Claude Code with this flag before the pairing step. Confirm that the session was launched with the command for your plugin:

```bash
claude --channels plugin:telegram@claude-plugins-official
```

```bash
claude --channels plugin:discord@claude-plugins-official
```